After trying Claude Mythos 5.1 on the Claude API, the creator of a beekeeping-advice service liked that quick questions returned fast while hive-disease puzzles got real reasoning. Production will run on Claude Platform on AWS, and he is choosing the model for it.

What he saw is adaptive thinking: Claude weighs each request and decides whether to think and for how long. Claude Platform on AWS offers it, but lists no Claude Mythos model for it. The supported choices are:

* Claude Fable 5.2, 5.1 and 5
* Claude Opus 5.6, 5.5, 5, 4.8, 4.7 and 4.6
* Claude Sonnet 5.6, 5.5, 5 and 4.6
* Claude Haiku 5.5

This list holds equally for the Messages API and for Managed Agents. He can pick, for instance, `claude-opus-5-6` and set `thinking` to `{"type": "adaptive"}` in Messages API requests. Managed Agents has adaptive thinking always on.